Even while a freshly created Claude Managed Agents (beta) session has no task, something is already happening in the background. A developer might create the session without `initial_events` and send the first user event afterward; the agent's first tool call then goes ahead without waiting for its execution space to be set up. What was being prepared since the moment of creation is the sandbox of the session's environment.